`cache_control` breakpoints, which are used for caching, are subject to a limit when a model gateway adds them to calls from a self-hosted Claude Managed Agents server. The limit depends on `inference.provider`. With the default provider, `anthropic`, the gateway must add none. With the `gateway` provider, it can add at most one. Some turns can fail if the gateway adds more than that.